**We run Entra ID with Conditional Access device policies. Which identity-provider sign-in option in Claude Desktop on 3P can meet those, and what are the prerequisites?**

Set `inferenceIdpAuthFlow` (available since version 2.7032.0) to `broker`. The sign-in then runs through the OS Microsoft Entra broker, which is Web Account Manager on Windows and Company Portal on macOS. This flow can satisfy Conditional Access device and token-protection policies. It does not work on Linux.

The broker flow needs Microsoft Entra ID. In `inferenceIdpOidc`, the object that describes your identity provider, set `issuer` to this value with your tenant ID filled in:

```
https://login.microsoftonline.com/{tenant-id}/v2.0
```

You also have to add the redirect URIs to your Entra ID application registration.